**Q: A teammate told me cache diagnostics are beta-only in the Anthropic TypeScript SDK. Is that still the case, and what is the field called?**

Your teammate's information is out of date. Version 0.129.0 (2026-09-28) brought cache diagnostics to general availability (GA). The field is named `diagnostics`, and it appears on two types: `MessageCreateParams` on the request side and `Message` on the response side.

Version 0.129.0 included two other type additions that you may notice after upgrading. One was the `between_tools` thinking type. The other was `ClientToolUnion`, a type for client-executed tools.